Two responses from the same Claude API integration can differ in shape: a multistep problem returns a long thinking block along with the answer, and a factual question can return the answer alone. Raising the effort setting doesn't remove the variation, because even the highest level carries no guarantee of thinking. What happened on the previous request predicts nothing for certain either, since the choice starts over each time. A parser must accept responses with and without thinking blocks whenever adaptive thinking, Claude's per-request decision about whether to reason, is in use.